A Slack thread that began before an admin connected a tool can leave Claude unaware of that new connector, meaning the connection added for the tool on the Claude Tag admin page. Starting a fresh thread solves it. The symptom to recognize in Claude Tag (available on Team and Enterprise plans) is a reply saying "I can't reach…" inside the older thread, even though the tool has since been connected.